**Q: Our team hasn't got much time for general talks. I had the impression that Anthropic's "Best Practices for Government: Cyber Defense and Incident Response with Claude" webinar was all overview, with nothing about getting started. Was anything practical promised?**

A: Practical material was promised, so that impression doesn't match Anthropic's announcement. One of the four listed learning points was actionable takeaways for a security team's first 30 days, including what to measure. Anthropic's description also told attendees, "You'll leave with best practices and actionable takeaways to try with your own team." The session was scheduled as a 45-minute webinar on January 27, 2027, from 9:00 to 9:45 AM PT.